If Claude starts a session in the cloud from a chat, that session lasts only as long as the chat does. The chat might be removed because the organization's custom conversation retention period deleted it, and the cloud session goes too. This link holds even though such transcripts have no default retention period of their own. In the Compliance API for Claude Enterprise, these records, including Cowork in the cloud, are called remote sessions.